**One prompt file, two commands, opposite placements**

A debate-coaching app stores its instructions in text files. The developer wants to load one when creating a Claude Managed Agents agent and another when overriding it for a session, using Anthropic's `ant` CLI.

The right placement for the `@path` file reference flips between the commands. On `ant beta:agents create`, the `--system` flag sends the path as written, so the field goes in a stdin body:

```sh
ant beta:agents create --name "Researcher" --model '{id: claude-sonnet-5-6}' <<'YAML'
system: "@./prompts/researcher.txt"
YAML
```

On `ant beta:sessions create`, the stdin body is the route that fails, because `agent.system` there receives the path as text. The whole object is passed as a flag instead, with the agent's ID in place of the dots:

```sh
--agent '{type: agent_with_overrides, id: ..., system: "@./prompt.txt"}'
```